**The organization's default environment**

The organization's default environment is the last fallback for Claude Tag channel sessions in Slack. Claude reaches it only after finding no environment in the channel's setting, an applicable channel rule, the workspace's setting or the organization-wide **Slack** page. An Owner chooses it under **Cloud sessions** at `claude.ai/admin-settings/claude-code`, which is a different admin page from the Claude Tag settings at `claude.ai/admin-settings/claude-tag`.